Google Cloud (Anthropic managed) serves the beta Create User Profile endpoint from `claude.googleapis.com`. The URL contains the Google Cloud project, written as `$ANTHROPIC_GOOGLE_CLOUD_PROJECT`, and the `global` location, and it ends in `/v1/user_profiles`. A POST to it registers an end customer using the same JSON body and the same `anthropic-version: 2026-10-21` header that the direct Claude API takes.

```
https://claude.googleapis.com/v1/projects/$ANTHROPIC_GOOGLE_CLOUD_PROJECT/locations/global/claudeOrganization/invoke/v1/user_profiles
```